A user who has a still post, poster or carousel made in CoDesign may ask for it to become a video. Other phrasings of the same wish are "animate this", "make it move", "motion version" or "make a loop of this". In each case the design already exists and only motion is wanted. The CoDesign plugin in the Claude marketplace handles such requests with its animate skill.